Elevator technicians dictate fault notes into an app whose Java backend has Claude tidy them up. Traffic goes through a gateway that requires a bearer token, and the Claude API key has to ride along. The old builder called `.apiKey()` and `.authToken()` together.

On Java SDK v3, that pair makes `build()` throw an `IllegalStateException`, since a client holds at most one credential. Set both headers by hand instead of using the two credential methods:

```java
AnthropicClient client = AnthropicOkHttpClient.builder()
    .putHeader("Authorization", "Bearer " + gatewayToken)
    .putHeader("X-Api-Key", apiKey)
    .build();
```

The token goes in `Authorization` with the `Bearer ` prefix, and the key goes in `X-Api-Key`. Configure the gateway to remove `Authorization` before the request continues, because the Claude API expects one credential per request.